**What levels can I budget at?**

*I'm new to Claude Models on Google Cloud (Anthropic managed) and sketching our cost controls. Is it one global number, or can I go finer?*

Three scopes are possible, and you choose by deciding whose spend to restrict:

| Whose spend | What to set |
| --- | --- |
| The whole Anthropic organization | **Monthly spend limit** |
| One workspace | A limit on that workspace (the Default Workspace can't have one) |
| One team | A separate Google Cloud project for the team, with a limit on that project's Anthropic organization |

Limits are set in the Claude Console at `platform.claude.com/spending/spend-limits`. A team needs its own project because IAM roles granted on a project let the team use every workspace in it.